**Q: Longtime user of the Anthropic Java SDK here. I've got two old workarounds I'd love to delete: one for pointing Vertex at a different URL, and some clunky branching over union types. Anything newer?**

Both areas got additions in August 2026. Version 2.54.0 (2026-08-13) allowed overriding the base URL for Vertex.

For unions, meaning types whose value is one of several variants, there were two client changes. Version 2.53.0 (2026-08-07) added accessors for properties shared across union variants. Version 2.54.0 then added a typed discriminator enum accessor on discriminated unions, where the discriminator is the value that identifies the variant. Upgrading to 2.54.0 or later gets you all three changes.